The founder of a budgeting app for students has a few hundred active users and wants one survey question that shows whether they really need it.

Anthropic's Founder's Playbook offers the Sean Ellis test, one of its two litmus tests for product-market fit; the other is the effort test. He asks his active users: "How would you feel if you could no longer use this product?" If more than 40% answer "very disappointed," the guide counts that as a meaningful indicator of product-market fit. The question goes to active users, and the share must exceed 40%. The result remains an indicator and not a verdict, since the Playbook says that no single data point confirms product-market fit and that the pattern has to hold across multiple iteration cycles.